Given a Python list of customer reviews, the Claude Message Batches API needs one entry per review, each with its own identifier and its own message parameters. Writing the entries out by hand does not scale, so the position of each review supplies the identifier. A list comprehension over `enumerate(reviews)` creates a `Request` wrapping `MessageCreateParamsNonStreaming` for each one, and `client.messages.batches.create` submits them together.

```python
reviews = ["Arrived late.", "Works perfectly."]

requests = [
    Request(
        custom_id=f"classify-{i}",
        params=MessageCreateParamsNonStreaming(
            model="claude-haiku-5-5",
            max_tokens=1024,
            messages=[{"role": "user", "content": f"One-word sentiment: {review}"}]
        )
    )
    for i, review in enumerate(reviews)
]
batch = client.messages.batches.create(requests=requests)
```